**Saving notes before a long conversation is condensed**

A technical writer spends hours in one Claude Code session restructuring a manual. Whenever she suspects the conversation is about to be summarized, she copies her working notes to a backup folder, and she often guesses too late.

The `PreCompact` hook runs before Claude Code performs a compact operation, so a backup script can run at the right moment. Its matcher value says what triggered the compaction:

| Matcher | When it fires |
| :- | :- |
| `manual` | `/compact` |
| `auto` | Auto-compact when the conversation reaches the auto-compact window, and idle compaction |

She picks `auto`, because those are the compactions she doesn't start herself. Her script can't announce the backup through `systemMessage` or use `continue`: Claude Code discards both fields from a `PreCompact` hook.